**Isn't revoking the API keys enough? I'd rather keep the tunnel.** *Its page in claude.ai says "This is a beta tunnel," and we had a leak.*

Revoking keys is only the first step. For a research preview MCP tunnel with that banner, cutting off access after any leak includes archiving it, and archiving is permanent. An Owner works in this order:

1. On the **Tunnels** page, revoke each active Tunnels API key with **Manage keys** under **Tunnels API**.
2. In **Organization settings > Connectors** (claude.ai/admin-settings/connectors), remove each custom connector that points at the tunnel domain.
3. Archive the tunnel.

After that, contact your Anthropic account team. More work follows if a private key, cluster, host, or Owner's account could also be exposed.